Code that gave an Anthropic SDK client both an API key and an authentication token used to send two headers, one per credential, on C# v12, Go v1 and Java v2. That arrangement ends once the two credential types share a single header, which leaves room for only one of them per client. The one-credential rule arrives with Claude API version `2026-10-21`, the version used by C# v13, Go v2 and Java v3.